**How many chats one request returns**

Up to 100 chats come back from the Claude API's List chats compliance endpoint when a request names no page size. A caller can lower that cap as far as 1 or raise it as high as 1000. The query parameter that controls this maximum on `GET /v1/compliance/apps/chats` is `limit`, shown here capping a page at 250 results.

```http
GET /v1/compliance/apps/chats?limit=250
```